Customers of a 3D printing service ask a chat assistant for quotes. Pricing needs a slicing simulation that takes a long time, and the conversation sits frozen until that tool returns, although Claude could be asking about material and color in the meantime.

Async tools on the Claude Messages API, launched on December 9, 2026, were made for slow calls like this one. The flow has three parts:

1. When Claude calls the simulation, the application answers right away with a `tool_result` block whose `status` is `"running"`.
2. Claude keeps working.
3. The application sends the tool's result when it's ready.

The launch also introduced a wait tool, which you declare in `tools`. Claude calls it when it has nothing else to do or say until a result arrives. Support depends on the platform and the model, so confirm both first.